**What `data_refreshed_at` can't tell you**

`data_refreshed_at` (Java, PHP: `dataRefreshedAt`; C#, Go: `DataRefreshedAt`) appears beside `data` (C#, Go: `Data`) in every Usage and Cost Analytics API response, including beta reports by project and project tag (header `analytics-usage-cost-2026-08-24`). Comparing it across two requests reveals a data refresh between them. It says nothing about changes between pages of one report, because each later page repeats the timestamp of the first.